**Q: With Arfiti in Claude, I assume the vendor's default account always wins when a purchase gets coded to the ledger. True?**

No, a client rule ranks above it. The Arfiti plugin has a skill named arfiti-account-choice that picks the ledger account for one purchase in Arfiti. The purchase can be a card charge that the bank agent posts or a single line of a supplier bill. The plugin's marketplace listing says the skill chooses from the records, following a fixed order of authority. That order starts with the client rule, and the vendor default comes second, with further sources after those two.